# Scoping sheet: a budget dashboard for two Anthropic organizations

A company has one Console organization and one Claude Enterprise organization, and it wants a dashboard with four panels. The Admin API (`https://api.anthropic.com/v1/organizations/*`) administers an organization: members, roles, invites, workspaces and their members, API keys, service accounts, workload identity federation, customer-managed encryption keys, and reports on rate limits, usage and cost. Each panel is checked against it below.

**Panel 1: usage and cost for both organizations.** The Usage and Cost Analytics API serves Console and Claude Enterprise organizations alike. The Anthropic SDKs expose it as `client.beta.organization.analytics.usage` and `client.beta.organization.analytics.cost`. It shares the `.analytics` accessor with the Claude Enterprise Analytics API, which is a different API.

**Panel 2: figures from an older script.** That script calls `GET /v1/organizations/usage_report/messages` and `GET /v1/organizations/cost_report`. Both legacy reports are still supported, so the script can keep running. The SDKs don't include them, so these calls stay raw HTTP.

**Panel 3: spend limits.** For the Claude Enterprise organization, `.spend_limits` needs a scoped key that the primary owner creates in claude.ai with matching scopes, not an `sk-ant-admin` key. The same kind of key serves the Claude Enterprise Analytics API, `.rbac_groups` and `.rbac_roles`, with `read:members` for custom-role reads. For the Console organization, the panel depends on an early-access preview open to some Console organizations, which lets an admin credential set, read, list and delete limits on the organization and its workspaces.

**Panel 4: end-customer profiles and a summary written by Claude.** Neither comes from the Admin API. User profiles for end customers are a separate API, and the Admin API does not send messages.